A language-tutoring startup routes different lessons to different Claude models, and it now wants every route to reach a hosted dictionary tool server. The developer has to know which of the configured models can do so.

The feature is the MCP connector, in beta, which connects the Messages API directly to remote Model Context Protocol (MCP) servers. It supports these models:

- Fable: `claude-fable-5-2`, `claude-fable-5-1`, `claude-fable-5`
- Mythos: `claude-mythos-5-2`, `claude-mythos-5-1`, `claude-mythos-5`, `claude-mythos-preview`
- Opus: `claude-opus-5-6`, `claude-opus-5-5`, `claude-opus-5`, `claude-opus-4-8`, `claude-opus-4-7`, `claude-opus-4-6`, `claude-opus-4-5-20251101`
- Sonnet: `claude-sonnet-5-6`, `claude-sonnet-5-5`, `claude-sonnet-5`, `claude-sonnet-4-6`
- Haiku: `claude-haiku-5-5`, `claude-haiku-4-5-20251001`

The developer compares each route's model ID with this list. A route running `claude-sonnet-4-6` or `claude-haiku-5-5` is covered, and a route whose model is absent should move to a listed one before it uses the connector.